**Startup check: how do I confirm the configured Claude model supports on-demand compaction, without sending a test conversation?**

Ask the Models API. Call it with the `compact-2026-09-04` beta header and read the model's `capabilities.compaction` field. In the C# and Go SDKs, the field is spelled `Capabilities.Compaction`.

On-demand compaction is a Claude API beta in which your application sends a conversation with `"compaction": {"type": "summarize"}` and receives a summary block in place of a reply. Model support is one of the requirements for that request, so reading the field at startup tells you whether the feature is available for your model. The same beta header goes on the compaction request and on every later request that carries the returned block.